**A request setting that is part of the rendered prompt**

Earlier turns of a conversation can be left untouched and their cached prefixes still be invalidated. In the Claude Messages API this can happen when a request-wide setting that shapes the rendered prompt changes from one call to the next. Moving from `output_config={"effort": "low"}` on one request to `output_config={"effort": "high"}` on the following one is such a change. The setting involved is top-level effort, which applies to the whole request rather than to a single turn, and altering it puts prompt caching at risk.